Inspectors at a field office complain that Claude Desktop keeps asking them to log back in. Some now leave the app running all day, hoping to stay signed in, and the office manager asks IT why that doesn't help.

Leaving Claude Desktop open does not by itself keep a Claude for Government session alive. A session ends after the period of inactivity that the **Session idle timeout** setting controls, or when it reaches the **Maximum session length**, if one is set. It also ends when the user or an administrator signs it out.

Since the inspectors are being asked to sign in more often than the agency intends, the request goes to a tenant administrator or an organization owner. That person reviews **Session idle timeout** and **Maximum session length** on the Config page of the Claude for Government portal. Anyone whose session has already ended signs in again.